`UpdateProspect`, `DeleteProspect` and `GetProspectbyID` are the Zoom Auto Dialer API operations that act on one existing prospect. The Zoom plugin for Claude lists their paths:

```
PATCH  /dialer/call-lists/{callListId}/prospects/{prospectId}
DELETE /dialer/call-lists/{callListId}/prospects/{prospectId}
GET    /dialer/prospects/{prospectId}
```

Updating and deleting share a path that includes the call list ID. Retrieval uses a shorter path that needs only the prospect ID.